"Org default" and "Role default" are the labels that Claude Code shows in `/model` for the default model a Claude Enterprise admin has set, meaning the model that new conversations start with. They appear for anyone who hasn't picked a model themselves. Anthropic described the labels in its July 1, 2026 Claude changelog entry on model entitlements and defaults.